A freelance bookkeeper is deciding whether to suggest an AI reporting tool to the cafés and repair shops she serves. First she wants to know which mistakes its authors anticipated.

The report-builder skill in Anthropic's Small Business plugin names them in a reference file titled "Gotchas," which covers seven failure modes:

1. Comparing a partial period against a full one.
2. Counting the same sale twice.
3. Letting a group disappear instead of showing zero.
4. Publishing grouped rows that don't tie to the total.
5. Re-interviewing the owner about a saved report.
6. Filling in a plausible number for a missing one.
7. Leading with the table.

For each, the file gives the reason it matters plus a bad and a good example. It singles out the sixth, the invented number, as the most serious failure in the skill.